A user who wants a 50-state survey of an employment rule has to request it explicitly, because the default answer covers just the jurisdiction or jurisdictions that matter to the question. Where the answer differs elsewhere in the employer's footprint (the states and countries where it has employees), the output format allows one line noting that and whether the differences are material. This scope is set by the `wage-hour-qa` skill, which Anthropic publishes in the employment-legal plugin of its claude-for-legal repository.